**Q: We got a prompt cache miss right after enabling fast mode in a running Claude Fable 5.2 chat. The messages didn't change. Bug?**

No, that is expected. Switching speed partway through a conversation misses the prompt cache, so the request where you changed the setting doesn't get the cached context.

Fast mode is the option you turn on with `speed: "fast"`, available on Claude Fable 5.2 and Claude Opus 5.5. It delivers up to 2.5x higher output tokens per second and is billed at twice the standard token prices. To avoid this miss, choose the speed when the conversation begins and hold it there. If a conversation does need to change speed, count the cache miss as part of the price of that switch, alongside the doubled token prices.